**I'm new to MCP Apps and would rather not write everything from scratch. Is there an official SDK, or some working code I can learn from?**

There is both. The SDK for MCP Apps, the official Model Context Protocol extension for interactive user interfaces, is the package `@modelcontextprotocol/ext-apps`, and its GitHub repository is `modelcontextprotocol/ext-apps`. The MCP Apps Working Group has that SDK in its scope, along with a reference host, example servers, and host integration examples. The reference implementation is in TypeScript. For SDK support in other languages, the group coordinates with a separate body, the SDK WG. Someone writing a server can start from the example servers, while someone building a host can study the reference host and the host integration examples.